**Q: So I asked around and everyone here knows our priority token numbers by heart, but that's all anyone knows. Is there more to one of these Claude API commitments that I ought to dig up?**

Two more things are worth finding. Alongside its input tokens per minute and output tokens per minute, a Priority Tier commitment names one specific model version, such as Claude Sonnet 4.6, and it has a duration of 1, 3, 6, or 12 months.

The model version tells you which model the prioritized capacity was committed for. The duration matters because Anthropic no longer sells Priority Tier commitments: your organization can keep using Priority Tier through the contract end date, and service tiers as a whole are now legacy. If you'll need guaranteed capacity, contact Anthropic sales.